# Questions an operator asks about a Claude Managed Agents deployment object

These answers concern the deployment object that `POST /v1/deployments` returns in Claude Managed Agents (beta). A deployment is a configured instance of an agent, set up to run autonomously.

**How can I tell whether this deployment has a recurring schedule?**
Look at `schedule`. Null means the deployment is manual-only. A non-null value enables scheduled execution and contains `type: "cron"`, an `expression`, an IANA `timezone` (for example "UTC" or "America/Los_Angeles") and computed timestamps for the next fires and the last run.

**What caps the spending of its sessions?**
The `budget` field, when it is present, is a spend ceiling that gets stamped onto each session created from the deployment. A deployment with no budget omits the field. Read the amount as cents written in a string: "500" is $5, not $500.

**Where do the sessions get stored credentials?**
They come from the vaults listed in `vault_ids`.

**The deployment is paused with `mcp_egress_blocked_error`. What is blocked?**
The deployment's agent uses an MCP server whose host is blocked by the environment's network policy. The value appears at `paused_reason.error.type`:

```json
"paused_reason": {
  "type": "error",
  "error": {"type": "mcp_egress_blocked_error"}
}
```

Compare the agent's MCP server hosts with the network policy of the environment named in `environment_id`.

**What does `organization_disabled_error` mean?**
The organization that the deployment belongs to is disabled.

**Why does the pause reason say only `unknown_error`?**
An error that was not recognized as any specific variant auto-paused the deployment. This type is the fallback, and it corresponds to a run whose `error.type` is also `unknown_error`. Code that switches on the pause error type should include a branch for it.